# Decision guide: can your organization use the Claude Tag API, and for what?

Claude Tag puts Claude in Slack, where it answers in a thread when someone mentions it. The Claude Tag API (beta, header `experimental-claude-tag-2026-10-21`) changes and audits its settings. Work through these questions before building on it.

**1. Is the organization a Claude Enterprise organization?**
If not, stop here: the API is limited to Claude Enterprise. If so, continue.

**2. Does it have a restricted compliance configuration, such as zero data retention?**

| Configuration | Requests it can send to the Claude Tag API |
|---|---|
| Restricted | `GET` and `DELETE` only |
| Not restricted | This particular limit does not apply |

With the restriction in place, design the integration around those two methods alone.

**3. Will the integration remove channels from Claude Tag?**
Treat that as a one-way step. The channel's sessions and memory are deleted along with the removal, and the action is irreversible. If the real goal is to control where Claude is on, look first at the `enabled` setting, which a channel can store or inherit.

**4. Who looks after the key?**
The primary owner creates an Enterprise Admin API key with the `read:claude_tag` scope, adding `write:claude_tag` when changes are needed. Ownership of the key rests with the organization, and a staff departure, even the creator's, does not switch it off. An audit-only tool can go without the write scope. Whichever scopes it holds, keep the key unshared and away from your repositories.